**The Automations.app ads plugin has a skill with "change approval" in its name, so I assume Claude pushes the approved changes live through it?**

No, ads-change-approval is draft only. In the Ads Reporting & Optimization - Automations.app plugin, the skill's description opens with the words "Draft only." and says to use it when action approval and monitoring is the primary task. What comes out of it is a draft, not an executed change. That matches the plugin as a whole, which Automations.app describes in the Claude marketplace as a set of 18 read-only skills.